**Q: Why can't I just call `input()` in my async MCP chat loop? It seems simpler than threads.**

`input()` blocks until the user presses Enter, and the event loop also has to service the Model Context Protocol (MCP) connection to the server. The Python MCP client tutorial therefore moves the call onto a worker thread with `asyncio.to_thread`:

```python
# input() blocks, so keep it off the event loop.
try:
    query = (await asyncio.to_thread(input, "\nQuery: ")).strip()
except EOFError:
    break
```

While the worker thread waits for typing, the event loop stays free to look after the connection. One side effect needs handling: on Ctrl-C, Python waits for the thread blocked in `input()`. The tutorial's entry point avoids that wait by running `signal.signal(signal.SIGINT, signal.SIG_DFL)` before `asyncio.run(main())`.